A student building her first tool server knows that she has to refuse a call whose header says `foo` while its body says `bar`, but she isn't sure what the reply should look like on the wire.

The Model Context Protocol (MCP) Streamable HTTP transport, revision 2026-07-28, gives an example body for this `HeaderMismatch` error, the error a server returns when headers and body disagree:

```json
{
  "jsonrpc": "2.0",
  "id": 1,
  "error": {
    "code": -32020,
    "message": "Header mismatch: Mcp-Name header value 'foo' does not match body value 'bar'"
  }
}
```

It is a JSON-RPC 2.0 error response. The `code` is `-32020`, and the example `message` names the offending header, `Mcp-Name`, along with both conflicting values. Her server sends this body together with HTTP status `400 Bad Request`.